**The API span and its place in a C# trace**

The API span is the OpenTelemetry span for the Claude API side of a call, and it is the innermost of three levels when the Anthropic C# SDK is called from inside one of your own spans. Directly around it sits the SDK span. Around the SDK span sits your span. That containment is what connects Claude API spans to your application's traces, so the step to take in C# code is to make the SDK call from within a span you started.